The Claude Mythos models, namely Claude Mythos 5.2, Claude Mythos 5.1 and Claude Mythos 5, appear in only one of the Claude API's two model lists for classifier refusals. They are included for the Messages API, where refusals are Available. They are absent from the list for Managed Agents, where refusals are in beta. A classifier refusal is a response with `stop_reason` set to `refusal`, returned when a safety classifier declines a request.